**Finding sandbox chart installs that still use `v1alpha1`**

Checking the cluster is only half of deciding whether self-hosted Claude Managed Agents needs an Agent Sandbox migration on Google Kubernetes Engine (GKE). Each environment's install of the sandbox chart must be inspected too, because any one on `v1alpha1` triggers the move to `v1beta1`. The answer is the API version on the `SandboxTemplate` object in that install's manifest. Helm prints the manifest, shown here for a release and namespace both named `cma`; use each environment's own values:

```bash
helm get manifest cma --namespace cma
```